Tomás is building a parts-quoting assistant for a bicycle shop and wants a plain, unoptimized version to time before he tries any speed tricks. The Claude Cookbook's latency guide starts from such a baseline: a tool-use loop on the Claude API in Python.

```python
m = client.messages.create(
    **cfg.kwargs(), max_tokens=MAX_TOKENS, system=prompt, tools=tools, messages=history
)
history.append({"role": "assistant", "content": m.content})  # thinking blocks included
uses = [b for b in m.content if b.type == "tool_use"]
```

Here `cfg` is the cookbook's own configuration object, which sets the model, effort, and thinking. The whole `m.content` goes into the history as the assistant turn, thinking blocks included. Tomás then runs each requested tool in `uses`, one after another, sends the results back in a user message, and repeats the call until the model records an answer.